**Requesting ZDR for the employee org ahead of the EFS link**

*Seems efficient to get zero data retention requested for our staff organization now, so it's ready when we connect it to the org that serves our customers. Good plan?*

No, because that request can block the link. For Enterprise Frontier Safeguards (EFS, in beta), the internal organization that holds your staff's Claude use should be left alone in three ways until it's linked to the customer-traffic organization:

- Make no zero data retention (ZDR) request for it.
- Accept no terms with it.
- Don't use it to open the Verification Portal (https://portal.anthropic.com).

A single one of these can be enough to block linking. Linking is started in the portal with the customer-traffic organization selected.